Whether the setup pod ever started decides which command to use after a Claude Enterprise MCP tunnel's Helm install fails on a hook. For a pod that never started, fix what this names:

```bash
kubectl -n mcp-tunnel describe pod <pod>
```

For a pod that ran, the error is in the log of the Job `mcp-tunnel-setup`, read with `kubectl -n mcp-tunnel logs job/mcp-tunnel-setup` and matched against the setup errors. Either way, run setup again afterward. Keep the `mcp-tunnel` namespace and Secret throughout, because that Secret may store a certificate authority (CA) the tunnel already has.